The Zoom plugin's Scribe API reference, in Anthropic's knowledge-work-plugins repository, records current limits that it observed in Zoom's sources for Zoom AI Services Scribe. A batch manifest holds at most `1000` file URIs. The `include_globs` filter accepts a maximum of `10` items, and `exclude_globs` has the same maximum of `10`. In a batch job request, `manifest`, `filters.include_globs` and `filters.exclude_globs` are subfields of `input`.